**Why are organization names in my Claude chat turning into links?**

*Since I enabled Candid, names of foundations that come up in my conversation link out to profile pages. I never asked for that. Did I switch on something by accident?*

No, that behavior is part of the Candid connector, the beta integration that gives paid Claude plan users access to Candid's nonprofit and philanthropic data. One of its capabilities is finding mentioned organizations: it automatically identifies organization names in the conversation and links them to their official Candid profiles.

You will also see this with research questions. If you ask about trends in climate philanthropy, for example, Claude links the organizations that are mentioned while it synthesizes the findings.